**Q: I want Claude Code sandboxed with fewer prompts, but Docker Compose has to run outside it and builds need GitHub and npm. What would a realistic config look like?**

This settings.json covers those needs:

```json
{
  "sandbox": {
    "enabled": true,
    "autoAllowBashIfSandboxed": true,
    "excludedCommands": ["docker compose *"],
    "filesystem": {
      "allowWrite": ["/tmp/build", "~/.kube"],
      "denyRead": ["~/.pgpass"]
    },
    "network": {
      "allowedDomains": ["github.com", "*.npmjs.org"]
    }
  }
}
```

Here `enabled` turns on the Bash sandbox, and `autoAllowBashIfSandboxed` skips most, though not all, permission prompts for sandboxed commands. The `excludedCommands` entry runs `docker compose` outside the sandbox. Under `filesystem`, `allowWrite` opens two extra write paths and `denyRead` hides your PostgreSQL password file. Finally, `allowedDomains` pre-allows GitHub and npm. The sandbox runs on macOS, Linux, and WSL2.